**Case review by** appears in a workspace's side panel on the Claude Console's Workspaces page. For a correctly set up Enterprise Frontier Safeguards (EFS) workspace on Claude Platform, it reads **My organization** or **My organization (approved user profiles only)**. EFS turns off Anthropic Human Review, in which an Anthropic team reviews what safety monitoring finds. Human Review goes off for newly created workspaces and existing ones alike.